**Q: Anyone can sign a JWT. What does Anthropic compare mine against before letting my workload call the Claude API?**

In Workload Identity Federation, the signed JWT from your identity provider is validated against trust rules that you configure in the Claude Console. Three resources make up those rules, and you need all three before any workload can federate:

- A **federation issuer** registers the identity provider whose signatures count.
- A **federation rule** describes the claims the JWT must carry.
- A **service account** is the non-human identity the workload gets to act as.

Read together, they say "tokens signed by issuer X, with claims that look like Y, may act as service account Z." When the JWT passes, Anthropic returns a short-lived access token bound to that service account in your organization.